`config/mcp-proxy.yaml` configures the proxy container in the Claude Platform MCP tunnels quickstart (research preview). It sets the listen address, the tunnel's domain, the TLS certificate and key paths, and the routes. On macOS and Linux the shell fills in the domain from the `TUNNEL_DOMAIN` environment variable:

```bash
cat > config/mcp-proxy.yaml <<EOF
listen_addr: ":8080"
tunnel_domain: ${TUNNEL_DOMAIN}
tls:
  cert_file: /data/tls.crt
  key_file: /data/tls.key
routes:
  echo: http://hello-mcp:9000
EOF
```

The one route sends the `echo` subdomain to the internal sample MCP server.